`evidence_details.due_by` is a field on a Stripe dispute that the review-reputation skill in Anthropic's Small Business plugin treats as a deadline. The skill tells Claude to surface any open one in the "do these three things" list. Square disputes are handled the same way as Stripe's, and the skill fetches them for the window from Square's disputes endpoint through `make_api_request`.